Skills and plugins are two ways to customize Claude in the new Claude experience, which merges Claude Cowork and chat. A skill teaches Claude how a user likes a task done, and Claude follows those steps whenever the task comes up. A plugin is a bundle: it packages skills and connectors for a particular role, with connectors being the links to apps such as Google Drive or Slack.